**Decision Guide: Choosing and Placing a Claude Code Hook**

These questions follow the hook-development skill in the plugin-dev toolkit, which covers hooks, the scripts that execute in response to Claude Code events.

**Is the check deterministic?** Use a command hook, which executes a bash command. The skill assigns this type to fast deterministic validations, file system operations, external tool integrations and performance-critical checks:

```json
{
  "type": "command",
  "command": "bash ${CLAUDE_PLUGIN_ROOT}/scripts/validate.sh",
  "timeout": 60
}
```

**Does the decision depend on context?** A prompt-based hook, in which a language model decides, fits better. According to the skill, such hooks reason in natural language, offer flexible evaluation logic without bash scripting, handle edge cases better, and are easier to maintain and extend.

**Should the hook act on a result?** Choose the PostToolUse event, which executes after a tool completes and is used to react to results, provide feedback or log. Pick the exit code by destination. Exit 0 shows stdout in the transcript, while exit 2 feeds stderr back to Claude. The hook's systemMessage is included in context.

**Is the hook a user setting?** Write it in `.claude/settings.json` in the direct format, which the skill describes as having events at the top level, no wrapper and no description field:

```json
{
  "PreToolUse": [...],
  "Stop": [...],
  "SessionStart": [...]
}
```

If the same event structure goes into a plugin's hooks.json instead, wrap it in `{"hooks": {...}}`.